A backend engineer at a hobbyist app has thousands of clips uploaded by members, and a colleague in the sports section has match highlights to publish. Both need recorded files prepared for on-demand viewing, and they suspect one setup won't suit both.

The `bitmovin-encoding-vod` skill, part of the Bitmovin plugin for Claude, guides a user through creating and starting a Bitmovin VOD (video on demand) encoding. It covers five routes: H.264 per-title, H.264 fixed ladder, AV1 per-title for UGC, H.264 hardware-accelerated sports clips, or a custom-built template. The member uploads are user-generated content, which matches AV1 per-title for UGC. The highlights match the H.264 hardware-accelerated sports clips route. For a case that fits none of the four named setups, the skill offers the custom-built template.